# How to read the messages of your latest session with the Python Agent SDK

This procedure uses two functions from `claude_agent_sdk`, the Python Agent SDK. Both are synchronous and return immediately, so the script needs no `await` and no event loop.

**Step 1: find the session.** Call `list_sessions(limit=1)`. Results are ordered by `last_modified` from newest to oldest, which makes index 0 the most recent session. Without a `directory` argument the search covers every project. Pass `directory="/path/to/project"` to stay within one project.

**Step 2: check that the list is not empty.** Guard the index with `if sessions:` before reading `sessions[0]`.

**Step 3: fetch the messages.** Give the session's ID to `get_session_messages()` and loop over the returned list.

```python
from claude_agent_sdk import list_sessions, get_session_messages

sessions = list_sessions(limit=1)
if sessions:
    messages = get_session_messages(sessions[0].session_id)
    for msg in messages:
        print(f"[{msg.type}] {msg.uuid}")
```

**Step 4: narrow the result if the session is long.** `get_session_messages()` requires only `session_id`. Its optional `limit` (default `None`) sets the maximum number of messages, `offset` (default `0`) skips that many from the start, and `directory` (default `None`) names the project to look in, with all projects searched when it is omitted. For example, `get_session_messages(session_id, limit=20, offset=40)` skips 40 messages and returns at most 20.

**Step 5: use the fields.** Each item is a `SessionMessage`. Its `type` is either `"user"` or `"assistant"`, `uuid` uniquely identifies the message, and `session_id` identifies the session. The raw content is in `message`, which is typed `Any`. Two further fields, `parent_tool_use_id` and `parent_agent_id`, relate to subagent messages, and `parent_agent_id` requires Python Agent SDK 0.2.140 or later.